Web search through an organization's own search provider stopped prompting in Claude Desktop v19.9903.0 (2026-12-10). In third-party (3P) deployments, it began running without asking in both Cowork and Chat. An administrator who wants to keep the question sets `WebSearch` to `ask` in the `builtinToolPolicy` setting.